**Q: Does the Code Review plugin on the Claude marketplace skip draft PRs? I assumed it does.**

Yes, it does. Drafts are one of four kinds of pull request that the Code Review plugin treats as not needing review and skips automatically. The other three are closed pull requests, automated pull requests, and pull requests that have already been reviewed. If you are still working on a draft, or a pull request has been closed or has had its review, the plugin filters it out without you having to exclude it yourself.